# Streaming a response with the Claude PHP SDK

Streaming delivers a Claude API response as a sequence of events, so text can be shown while it is still being generated. In the Claude PHP SDK, installed as the Composer package `anthropic-ai/sdk`, the entry point is `$client->messages->createStream()`. It returns a stream object, and a plain `foreach` loop walks through the events.

```php
use Anthropic\Messages\RawContentBlockDeltaEvent;
use Anthropic\Messages\TextDelta;

$stream = $client->messages->createStream(
    model: 'claude-opus-5-6',
    maxTokens: 64000,
    messages: [
        ['role' => 'user', 'content' => 'Write a haiku'],
    ],
);

foreach ($stream as $event) {
    if ($event instanceof RawContentBlockDeltaEvent && $event->delta instanceof TextDelta) {
        echo $event->delta->text;
    }
}
```

A delta is an incremental piece of a content block. The condition in the loop makes two checks: the event has to be a `RawContentBlockDeltaEvent`, and the delta that it carries has to be a `TextDelta`. Only then does the code read `$event->delta->text`. Both classes live in the `Anthropic\Messages` namespace.

The call passes `model:`, `maxTokens:` and `messages:` as named parameters, a style that needs SDK v0.5.0 or newer. Releases up to and including v0.4.0 took one `$params` array, and running the code above on them throws `Unknown named parameter $model`. The command `composer require "anthropic-ai/sdk"` upgrades the package.

Echoing deltas covers display. A program that also needs the whole message, with its stop reason, usage and parsed tool input, should hand the events to `Anthropic\Lib\Streaming\MessageAccumulator`, which assembles that message so that no hand-written joining of deltas is required.